**I'd like to split one Claude chat into two experiments, one told to refactor and one told to only write tests. Should each copy get its own system prompt?**

No. On Claude models with preserved thinking (Claude Fable 5.2 and Claude Sonnet 5.5, for instance), editing the top-level `system` can invalidate the thinking already in the history. Leave the shared history alone and give each fork its instruction in its first new user message, or in a `role: "system"` message placed after that user message on a model that accepts system messages:

```json
{ "role": "user", "content": "Only write tests in this branch." }
```

If a new conversation needs a different history, the thinking blocks can't be carried over to it. Begin that conversation from a summary.